**Must Claude be taught the Skill format before drafting one?**

Some developers expect to prepare a system prompt explaining Skill structure, or to load a "writing skills" skill, before asking Claude for help with authoring. Neither is required. A plain request to create a Skill is enough, and the reply is properly structured content with appropriate frontmatter and a body. Claude models handle this format natively. The result is the content for `SKILL.md`, the file that Claude reads when an Agent Skill becomes relevant to a task.